# Worked example: routing three Telnyx questions

Suppose a developer who uses Telnyx has added the Telnyx AI plugin from the Claude marketplace and brings three unresolved questions. Each one matches a different skill in the plugin.

**Question 1: "My knowledge base embedding task shows partial success. What does that mean?"** The matching skill is `embedding-status`. It explains the status of a Telnyx knowledge base embedding task that already exists, and partial success is among the statuses it covers. After the explanation it recommends which diagnostic check to perform next. The developer should not expect a new task from it, because the skill does its work without starting another one.

**Question 2: "My number is portable, so why is it not with the new carrier?"** This belongs to `telnyx-porting-in`, an offline Telnyx diagnostic for inbound number porting (bringing a phone number over from another carrier). The situation it is written for is exactly this one: a portable number has not moved to the new carrier.

**Question 3: "I ran an availability search and saw a phone number. Is it mine?"** Here the developer turns to `telnyx-numbers`, also an offline Telnyx diagnostic. It covers number availability and account ownership, and it addresses whether a number appearing in an availability search belongs to the user's account.

In summary, the embedding question goes to `embedding-status`, the unmoved number to `telnyx-porting-in`, and the ownership question to `telnyx-numbers`.